`crm-autopilot` is a skill in Anthropic's small-business plugin, which lives in the anthropics/knowledge-work-plugins repository on GitHub. Among its reference files is a cleanup checklist that lists the fields the skill checks during a deal cleanup and the evidence needed to flag each one. The checklist runs when the user says "clean up HubSpot," "clean up Salesforce," or "is this deal up to date," and the request is scoped to a specific deal.